Two Google Cloud projects hold a music-licensing company's Claude work, both on Claude Models on Google Cloud (Anthropic managed). One Claude organization powers a rights-search product for clients, and the other runs a staff contract-drafting helper. The developer wants Anthropic's safeguards program for the staff side and assumes she should start from there.

Enterprise Frontier Safeguards (EFS), in beta, works the other way around. On Claude Models on Google Cloud (Anthropic managed) and on Claude Platform on AWS, a company that serves customers from a separate organization applies from that customer-serving organization in the Verification Portal, Anthropic's site for applying to programs. To use EFS in the internal organization, she contacts the company's account team instead of opening the Verification Portal from it.